**Reading raw stream events from Claude. Which field has the actual words?**

Look at `delta.text` in `content_block_delta` events whose delta type is `text_delta`. When the Claude Messages API streams a response (`"stream": true`), a text block's content comes in fragments shaped like this:

```json
{
  "type": "content_block_delta",
  "index": 0,
  "delta": { "type": "text_delta", "text": "Hello frien" }
}
```

The `index` identifies the content block that the fragment belongs to. As `"Hello frien"` shows, a fragment can end in the middle of a word, so join the `text` values for a block in the order they arrive. Check `delta.type` first, because `content_block_delta` events also carry other delta types, such as `input_json_delta` and `thinking_delta`.